Priya runs people operations alone at a forty-person design studio. Her days are split between looking up staff records, sorting out leave, producing reports for the founders, following candidates and nudging people about their goals. She already works in Claude for much of her writing and wants to know whether it can reach her HR system too.

Her studio keeps all of this in BambooHR, and the Claude marketplace has a BambooHR listing at claude.com/marketplace/plugins/bamboohr. The listing connects BambooHR to Claude so that Claude can look up employee records, manage time off, run HR reports, track hiring, and keep goals moving. Those five areas match the five piles on Priya's desk. To set it up, she opens the listing and uses its "Add to Claude" link.